**Before a Claude Enterprise owner commits to an Azure key**

Every user is affected when a Claude Enterprise organization adopts a customer-managed encryption key (CMEK): some features switch off or behave differently, and the key can't be taken back out. Run any trial in a separate organization. When ready, click **Add key**, select **Azure Key Vault**, check the box saying you read the CMEK documentation, and click **Continue**. All of this starts in claude.ai under **Organization settings**, at **Encryption keys** on the **Data and privacy** page, `https://claude.ai/admin-settings/data-privacy-controls`.